`issuer_id` is an optional string query parameter of List Federation Rules (`GET /v1/organizations/federation_rules`) in the Claude API. It filters the results to the rules that reference the given federation issuer. In this example, `$ISSUER_ID` holds the issuer's ID, and the bearer credential must be an `org:admin` OAuth access token, not an Admin API key.

```bash
curl "https://api.anthropic.com/v1/organizations/federation_rules?issuer_id=$ISSUER_ID" \
    -H 'anthropic-version: 2026-10-21' \
    -H "Authorization: Bearer $ANTHROPIC_API_KEY"
```